**I maintain a wrapper library that many different companies run with their own API keys. Can I turn on message threads by default for all of them?**

Not for every organization. Message threads, the Claude Messages API beta that stores a conversation briefly on the server (`thread` field, header `message-threads-2026-08-12`), don't support two kinds of organization: those with HIPAA readiness enabled and those with Inference hooks enabled. Either setting alone is enough to rule threads out.

The limit comes from the organization's configuration, so reshaping the thread request won't lift it. Give your library a path that omits `thread` and sends the full `messages`, `system` and `tools` on each turn, and use that path for those organizations.